Fatima's client for a print shop treats every non-error reply as a finished job. Sometimes the server cannot go on without more details, and she has been guessing at that case by checking which fields happen to be present.

The Model Context Protocol (MCP), specification version 2026-07-28, gives her a direct signal. MCP results are polymorphic, meaning that a server can return different structures depending on the outcome. The `resultType` string inside `result` tells the client how to parse and handle the object:

- `"complete"`: the request completed successfully, and the result contains the final content.
- `"input_required"`: the request is incomplete, and the result contains an `InputRequiredResult` object with the additional information needed.

Fatima reads `resultType` first and branches on it. A missing `resultType`, as with servers on earlier protocol versions, counts as `"complete"`, and an unrecognized value is invalid.